Kenji, an IT administrator at a publishing house, wants a trend line of Claude activity across the whole company for the past two weeks, with one point per day. He is writing type definitions and needs to know what each point in the response is called.

The Claude organization Analytics API returns organization-wide activity summaries for a date range from this endpoint:

```
GET /v1/organizations/analytics/summaries
```

The per-day entry in the `/summaries` response is the `AnalyticsSingleDayActivitySummary` object. The request covers a range of dates, while each entry covers a single day, which matches Kenji's chart. He models each point on his trend line as one `AnalyticsSingleDayActivitySummary` and plots the entries by day.